**Q: I believe I can just paste interview notes into Anthropic's Product Management plugin to synthesize research, rather than pulling them from a connected tool. Is that right?**

Yes. In the example workflow for `/synthesize-research` in Anthropic's Product Management plugin, research can be pasted, uploaded as files, or pulled from connected sources. The user in that example pastes 8 interview transcripts.

The command turns interview notes, survey data, and support tickets into structured insights. It identifies themes, builds personas, and surfaces opportunity areas with supporting evidence. The example ends with a synthesis containing key findings, personas, opportunity areas, and evidence.